**Hand-written read/write loop for downloads: still needed?**

*Years ago I learned to copy streams with a `byte[]` buffer and a `while` loop. I'm about to do the same to move a Claude API file download into an output stream, using the Anthropic Java SDK.*

Skip the loop. `client.files().download(...)` returns a binary response as `com.anthropic.core.http.HttpResponse`, and `response.body().transferTo(...)` sends its content to any `OutputStream`. Make the call inside try-with-resources:

```java
import com.anthropic.core.http.HttpResponse;
import java.nio.file.Files;
import java.nio.file.Paths;

try (HttpResponse response = client.files().download(params)) {
    response.body().transferTo(Files.newOutputStream(Paths.get(path)));
} catch (Exception e) {
    throw new RuntimeException(e);
}
```

In this example, `params` is your download parameters, and the target is a stream opened on the local `path`. Swap the argument of `transferTo` for whichever `OutputStream` your code already has.